Goony, the weekly planner plugin in the Claude marketplace, does not keep its plans only in the chat with Claude. Its listing states that everything also shows up on goonyai.com. The site can be viewed on a phone or on a laptop, so a week that was planned in conversation with Claude is visible from either kind of device.